A recruiting assistant normally leaves Claude's `wait` call unanswered until a background job ends. One response asks for `rank_applicants`, calls `wait`, and includes a calendar lookup through the MCP connector that has no result yet. Its `stop_reason` is `tool_use`.

Async tools on the Claude Messages API usually let the application hold a wait call, but not here. The API runs a pending MCP connector or server tool call only when the next request arrives, so holding the wait would delay the lookup. One `user` message answers all the `tool_use` blocks right away. A first result can be a running result, and late results of earlier async calls fit in the same message:

```json
{
  "role": "user",
  "content": [
    { "type": "tool_result", "tool_use_id": "toolu_11", "status": "running", "content": "Ranking started." },
    { "type": "tool_result", "tool_use_id": "toolu_12", "content": "The wait ended right away." },
    { "type": "tool_result", "tool_use_id": "toolu_04", "content": "Resume import finished: 212 files." }
  ]
}
```

User text stays out of this message while the lookup is unfinished.